**Customer-Operated Credential Systems (Red Team Access and Specialized Access)**

Customer-Operated Credential Systems is the requirement in Anthropic's Cyber Verification Program that covers credentials issued by a customer's own systems, at Red Team Access and Specialized Access. Such credentials must expire within 12 hours. They may be issued to people only after phishing-resistant multi-factor authentication, and to services only after a verified workload identity. They must leave no static credential on endpoints, in source code, or in shared stores. The keys and secrets able to issue model credentials belong in a secrets manager or key management service with access logging.